**"Confirm Cleanup + Upgrade Posture" in the Contact Center Web runbook**

"Confirm Cleanup + Upgrade Posture" is step 5 of the Contact Center Web 5-Minute Preflight Runbook, part of the partner-built Zoom plugin in Anthropic's knowledge-work-plugins repository. It sets three checks for a Zoom Contact Center integration. The channel session is ended and service resources are released cleanly. App lifecycle callbacks are forwarded in iOS integrations. Release notes are re-checked for renamed or deprecated methods before upgrades.